Sam accidentally pasted a Claude API credential for his team's support bot into a shared chat. He needs to shut that one off and issue a replacement, without wading through every other team's credentials.

The API keys page in the Claude Console, at platform.claude.com/settings/keys, handles both jobs. The support bot has its own Workspace, a space that separates API resources by use case, and selecting it in the Workspace dropdown menu lists only that Workspace's keys.

For the replacement, Sam clicks "Create key," gives the key a descriptive name such as "support-bot-prod," and clicks "Create key" again. To revoke the exposed key, he finds it in the list, clicks the ellipsis next to it, selects "Disable API key" or "Delete API key," and confirms. Deleting an API key is permanent and cannot be undone.